The `linear/` quickstart for Claude Managed Agents answers `@mentions` and assignments in Linear issues with a comment, using a stateless Bun webhook bridge on Linear's Agent Platform. An `AgentSessionEvent` creates a session whose `metadata` holds the Linear session and organization IDs, and the handler posts a "thought" inside Linear's 10-second window. The `session.status_idled` webhook later reads that metadata back to post the reply. Installation goes through Linear OAuth with `actor=app`, the first workspace to install owns the bridge, and pressing Stop in Linear interrupts the running session.